**Second revoke attempt fails on a leaked tunnel token**

An Owner tries to revoke a leaked token on a Claude Enterprise MCP tunnel, the attempt fails, and a second try fails as well. At that point the incident is handled as a compromise. The same escalation happens when every install's certificate authority (CA) fingerprint has been checked and a CA or token remains that no one can explain. A leak that matches none of the compromise cases stays with the leaked-token response, while these situations move to the compromise response.